The Claude desktop app is available for macOS, Windows and Windows (arm 64). According to Anthropic's Claude product overview page, it adds what Claude on web and mobile can't reach: the folders and applications on the user's own computer. Anthropic's advice is conditional, telling people to start with the desktop app if that is where their work lives.